Multimodal Capabilities is the Claude Cookbooks category (GitHub repository anthropics/claude-cookbooks) for recipes that involve images. Under its Vision with Claude entry are four notebooks: getting started with images, best practices for vision, interpreting charts and graphs, and extracting content from forms. A separate recipe, Generate images with Claude, is kept in `misc/illustrated_responses.ipynb` and uses Claude with Stable Diffusion for image generation.